`session_id`, `environment_id` and `deployment_id` are `group_by[]` dimensions for Claude Managed Agents cost on the Claude API's beta Get Cost By Dimension endpoint (`GET /v1/organizations/analytics/cost`). `session_id` identifies the session that incurred the usage, `environment_id` the environment the session ran in, and `deployment_id` the deployment that started the session. Each field in a row's `group` object is populated only when that dimension was requested. All three are null for usage outside a managed session, and `deployment_id` is null as well when no deployment started the session.